**No advisor swap unlocks plaintext for this executor**

Switching to a plaintext advisor such as Claude Opus 4.8 is one way to see the guidance from the Claude API's beta advisor tool, but one Sonnet executor (the request's `model`) rules it out. Pairing it with Opus 4.8 produces a 400, as does pairing it with Claude Opus 4.7, Opus 4.6, Sonnet 5 or Sonnet 4.6. Each remaining valid advisor sends an encrypted `advisor_redacted_result`, which can be replayed and cannot be read. A developer who needs the advice text must therefore pick an executor other than `claude-sonnet-5-5`.